Claude Opus 4.7 marks the low end of Opus support for task budgets, the Messages API beta that sets an advisory token total for an agentic loop. No Opus model with a lower number is listed. It is supported on the Claude API, Claude Platform on AWS, both Claude Models on Google Cloud offerings (Anthropic managed and Google managed) and Microsoft Foundry (hosted on Anthropic). Microsoft Foundry (hosted on Azure) leaves it out. Claude Opus 4.8, Claude Opus 5 and Claude Opus 5.5 have support on every one of these platforms, Azure hosting included.